Claude's memory is on by default for Free, Pro, Max and Ultra plans on the web, Claude Desktop and Claude Mobile. Team and Enterprise plans work differently: there, owners control whether memory is available. The feature also extends to Claude projects, each of which has its own memory.